Hannah is the operations lead at an architecture practice. She handles the firm's Claude settings in the Enterprise Admin Console, and a developer has just sent her the details of a repository holding the firm's plugins. She wants to make them reachable from Claude Desktop on 3P without touching device profiles.

That repository is a plugin marketplace, a catalog file called `marketplace.json` that lists Claude plugins. The Enterprise Admin Console is one of the places where it can be added:

1. Open **Organization settings**.
2. Go to the **Plugins** page under **Desktop 3P**.
3. Under **Plugin marketplaces**, click **Add**.
4. Fill in the entry.
5. Click **Save changes**.

The entry needs a `source`, which is `"github"`, `"git"` for another git host, or `"url"` for a marketplace hosted over HTTPS. Once it is added, the marketplace shows up in Claude Desktop on the **Plugins** page, labeled **Managed by your organization**.